**Can older Claude 4.x models still do computer use?**

*Our pipeline is on Claude Sonnet 4.6, and a colleague told me computer use is only for the newest models now. Do we have to switch?*

Your colleague is mistaken: Claude Sonnet 4.6 supports the computer use tool (screenshot, mouse, and keyboard control of a desktop) in beta. The Messages API offers it in beta for Claude Opus 4.7, Claude Opus 4.6, Claude Opus 4.5, Claude Sonnet 4.6, and Claude Haiku 4.5 on these platforms:

- Claude API
- Claude Models on Google Cloud, both Anthropic managed and Google managed
- Microsoft Foundry hosted on Anthropic
- Amazon Bedrock (bedrock-runtime)
- Claude Platform on AWS

For Claude Sonnet 4.6, use the `computer_20251124` tool version with the beta header `computer-use-2025-11-24`.